**I'm new to this. Is there one kind of key for the Claude Compliance API, and who on my team makes it?**

There are two kinds, and the Claude product that your organization uses decides which one you create. The first is the Compliance Access Key, which primary owners and organization owners create in claude.ai. The second is the Console Admin API key, which organization admins create in the Claude Console. So start by identifying the product, then find the person with the matching role. If your work is in claude.ai, ask a primary owner or an organization owner for a Compliance Access Key. If it is in the Claude Console, ask an organization admin for a Console Admin API key.